**Q: I've been reading through the equity-research plugin in anthropics/financial-services. I assumed the `catalysts` command file spells out the whole calendar-building process itself. Is that right?**

No, the file is short and hands the work to a skill. The `catalysts` slash command, in the equity-research vertical plugin of Anthropic's anthropics/financial-services repository, gives Claude this instruction:

```
Load the `catalyst-calendar` skill to build or review upcoming catalysts across the coverage universe.
```

The skill that Claude is told to load is `catalyst-calendar`. The job can be either building the upcoming catalysts or reviewing them, and its scope is the coverage universe. Apart from its front matter, the command file adds only one other instruction, which covers the timeframe to use.